**Q: We've used several Claude Opus 4.x versions over time. Is there one cumulative document, or do I look each one up?**

Look each one up. Claude Opus 4.8, 4.7, 4.6, 4.5 and 4.1 each have an individual system card, a detailed document for that version. The URLs share a pattern, with a hyphen replacing the dot in the version number:

- Claude Opus 4.8: https://www.anthropic.com/claude-opus-4-8-system-card
- Claude Opus 4.7: https://www.anthropic.com/claude-opus-4-7-system-card
- Claude Opus 4.6: https://www.anthropic.com/claude-opus-4-6-system-card
- Claude Opus 4.5: https://www.anthropic.com/claude-opus-4-5-system-card
- Claude Opus 4.1: https://www.anthropic.com/claude-opus-4-1-system-card

All five appear as distinct entries on the Claude Platform Model cards page.